**Q: First time using Zapier for Sales with my team. Where do we start, and what gets connected?**

The plugin includes a component called sales-setup for this. Its description on the Claude marketplace says it sets up Zapier for a sales rep or a team on Follow Up Boss, Salesforce, HubSpot, Pipedrive or Close. Setup connects three things: the CRM, the phone and the calendar. Once those are connected, sales-setup shows today's leads or bookings. It is one of six named components in Zapier for Sales, and it applies whether a single rep or a whole sales team is being set up.